**`/install-github-app`**

`/install-github-app` is the slash command, run inside Claude Code, that begins setup of the Claude Code GitHub Action (`anthropics/claude-code-action@v1`).

```
/install-github-app
```

It walks you through two things: installing the GitHub app, and setting the Anthropic API key secret on the repository. Running it requires repo admin, so a contributor without that access needs someone who has it.